**`code_execution` tool versions in the Claude Messages API**

`code_execution` is the `name` under which the code execution tool is declared in the `tools` array of the Claude Messages API. That name is the same for every version. The version is picked with `type`, which takes one of four values: `code_execution_20250522`, `code_execution_20250825`, `code_execution_20260120` or `code_execution_20260521`.

```json
{
  "type": "code_execution_20260521",
  "name": "code_execution"
}
```